BundlePublisher is a SPIRE Server plugin type that helps automate JWKS updates for an Anthropic federation issuer in `inline` mode, where signing keys are registered directly. Configure `aws_s3`, `gcp_cloudstorage`, or `k8s_configmap` with `format = "jwks"`. On every rotation, the plugin pushes the JWT signing keys to external storage. A second step remains: update the issuer's inline keys through Anthropic's Admin API. This arrangement keeps Claude API Workload Identity Federation current without exposing a public discovery endpoint.